**An auditor sent me a sample of Access Transparency events to check. Can I verify only those without disturbing the state file of my scheduled `axt-verify` job?**

Yes, use `axt-verify events FILE`. It takes events you already hold, such as an auditor's sample or an export of your own, and proves that each one is still committed in your organization's transparency log (beta) under the current checkpoint. A checkpoint is the signed statement that commits to all log entries so far. The command neither reads the Activity Feed nor touches the state file.

There is a second narrow command, `axt-verify checkpoint`. It carries out only the checkpoint step and the append-only step, which proves that the log extends the checkpoint saved earlier.